**Q: So here's my situation. In one Agent SDK session I asked Claude to refactor a file, loved the result, then asked for tests, and the tests are awful. Which checkpoint gets rid of only the tests?**

Rewind to the second prompt's checkpoint, the one for the request to add tests. With Claude Agent SDK file checkpointing, each prompt that starts a turn is a checkpoint identified by its user message UUID. Rewinding to the second prompt's UUID keeps the refactor and undoes the tests, while the first prompt's UUID would return tracked files to their original state and discard the refactor too. Pass the UUID to `rewind_files()` (Python) or `rewindFiles()` (TypeScript). This covers changes made through Write, Edit and NotebookEdit; subagent edits aren't tracked.